**A 400 error after moving a thinking request to a newer Claude model**

When a Messages API request with a fixed thinking budget starts failing with HTTP 400 after a move to Opus 4.7 or newer, Sonnet 5 or newer, or Fable / Mythos 5, 5.1 or 5.2, look inside the `thinking` object for `budget_tokens`. Those models no longer take that parameter. Two earlier models, Sonnet 4.6 and Opus 4.6, mark it only as deprecated. The replacement in each case is `{"type": "adaptive"}`, the adaptive thinking setting.